A billing backend that Noor maintains in TypeScript talks to a Model Context Protocol (MCP) server using a shared secret that travels to the authorization server with each token request. She would like the service to prove its identity without sending a long-lived value, and she holds an RSA private key in PEM form.

`PrivateKeyJwtProvider` in the MCP TypeScript SDK fits. It implements the JWT assertion format that the OAuth Client Credentials extension recommends: the client signs a short-lived token with its private key, and the authorization server verifies the signature against the client's registered public key.

```typescript
import { PrivateKeyJwtProvider } from "@modelcontextprotocol/client";

const provider = new PrivateKeyJwtProvider({
  clientId: "my-service",
  privateKey: process.env.CLIENT_PRIVATE_KEY_PEM,
  algorithm: "RS256",
  expectedIssuer: "https://auth.example.com",
});
```

Here the key is read from an environment variable, `algorithm` selects RS256 signing, and `expectedIssuer` makes the client refuse any other authorization server.